**Q: I never added a `thinking` field to my Claude Haiku 5.5 requests and no reasoning text comes back, so thinking is off, right?**

It's on. Claude Haiku 5.5 runs adaptive thinking by default, and the missing text comes from a separate default: thinking text is omitted unless the request asks for it. Set `display: "summarized"` and you get summaries of the thinking.

Turning thinking off takes an explicit setting:

```
thinking: {type: "disabled"}
```

Claude Haiku 5.5 accepts this only when `effort` is `high` or below. The default effort is `medium`, so a request that leaves effort alone qualifies. At levels above `high`, such as `max`, thinking can't be disabled.